**Q: Our workers handle jobs for dozens of tenants. If one job picks up the wrong user profile ID, our error dashboard will flag it, won't it?**

Not if that ID belongs to another linked customer. In Linked billing, a beta feature of Claude Platform OAuth, a customer-billed Claude API request names the paying customer's user profile in the `anthropic-user-profile-id` header. When the header holds a different linked customer's profile, Anthropic charges that other customer's Claude organization and returns no error. A billed request that succeeds comes back as a normal response that doesn't say who paid, so an error dashboard has nothing to catch. The check belongs in your back end: before each request goes out, confirm that the profile ID is the one stored with the record of the customer whose job is running.